In VS Code, Claude Code began prompting for a plugin's unset options at install time on September 29, 2026, with version 2.1.285, and added a gear on each such plugin's row for editing them afterward. It also started requesting confirmation before a marketplace is removed or before a plugin enabled by the project's shared `.claude/settings.json` is switched off. Both changes live in the extension's Manage plugins dialog.